**Sequence of a session: from case study to newsletter**

This timeline follows the instructions of the draft-content skill, from the marketing plugin in Anthropic's anthropics/knowledge-work-plugins repository, for a user who wants a case study and later an email version.

**Stage 1: brand voice.** Claude is to check the situation first. When the user's local settings file has a brand voice configured, it is applied automatically and the user is informed. Otherwise Claude asks whether there are brand voice guidelines to follow, with a neutral professional tone as the fallback. The resulting tone must stay consistent across the draft.

**Stage 2: the case study.** The title emphasizes the result. A customer overview gives industry, size and challenge, followed by a challenge section and a solution section on what was implemented. The results section needs metrics, and the skill directs Claude to prompt the user for that data. A customer quote placeholder and a call to action complete the piece.

**Stage 3: notes after the draft.** Claude is told to add a brief note on the brand voice and tone applied, any SEO recommendations if the content is for the web, and next steps such as "Add customer quotes".

**Stage 4: the follow-up question.** The skill has Claude ask whether the user wants any section revised, the tone adjusted or a variation created for a different channel. Here the user picks an email newsletter.

**Stage 5: the newsletter.** This outline starts with 2-3 subject line options, weighed with open rates in mind, and preview text. A greeting leads into body sections arranged in a clear hierarchy. The draft also supplies text for the call-to-action button, a sign-off and a reminder to include an unsubscribe note.